On work that an older Claude model mostly fails, the saving from an upgrade is set by how many more tasks the newer model passes. A rise from 15% to 41% of tasks solved went with a fall in cost per solved task from $63 USD to $28 USD, which is 56% less. Anthropic measured those numbers for the move from Claude Opus 4.8 to Claude Opus 5, both at `high` effort, on Terminal-Bench 3.